Oskar runs Claude Code in `bypassPermissions` mode in a scratch project. He presses `←`, dispatches another task, and finds it in Manual mode with this notice:

```text
Bypass permissions was requested at launch and ignored
```

Pressing `←` opened agent view, the research preview for managing background sessions. A session dispatched from there falls back to the permission mode of the session he came from when no `permissions.defaultMode` applies. With `bypassPermissions`, the new session can start in Manual mode instead. That happens when his acceptance of the bypass disclaimer is recorded only in `.claude/settings.local.json` or a `--settings` file.

Oskar has two options. He can continue in Manual mode, or he can add that acceptance to `~/.claude/settings.json`. Before choosing the second, he should remember that `bypassPermissions` lets a session he isn't watching act without approval.